Skills offered by a remote MCP server can run code, and the server is free to alter them whenever it likes, so Claude Desktop doesn't use them by default in third-party (3P) deployments. For a trusted server, an administrator can make its skills available to Claude Opus 4.8 and to models released later. Since v20.24353.0 (2027-01-05), this is done by turning on `skillsEnabled` in the server's remote `managedMcpServers` entry.